**Self-check quiz: five situations with `str_replace_based_edit_tool`**

Each item assumes an application that runs Claude's text editor tool through the Messages API, using type `text_editor_20250728` (Claude 4 and later models). Answer before reading on.

**1. Claude's `str_replace` search text differs slightly from the line in the file. Is a near match enough?**
No. The `str_replace` command, which swaps old text for new text, requires an exact match. The application should confirm exactly one match or return an appropriate error.

**2. The search text occurs three times. What goes back to Claude?**
An error result goes back, like this one:

```json
{
  "role": "user",
  "content": [
    {
      "type": "tool_result",
      "tool_use_id": "toolu_01A09q90qw90lq917835lq9",
      "content": "Error: Found 3 matches for replacement text. Please provide more context to make a unique match.",
      "is_error": true
    }
  ]
}
```

**3. Which parts of that JSON recur in every failure report?**
The `user` role, the `tool_result` block, a `tool_use_id` that matches the failed call, an error message as `content`, and `"is_error": true` all recur.

**4. The match is unique, but the application lacks the right to write the file. What now?**
It returns another flagged `tool_result`, with text such as "Error: Permission denied. Cannot write to file." Permission issues during creating or reading a file are reported as errors too.

**5. A project has helper modules in several directories, and the user types "Review my helper file". How could the prompt improve?**
It should state the path explicitly, which matters most with multiple files or different directories. A stronger version is "Can you check my utils/helpers.py file for any performance issues?"